**Q: I work in sales ops and I'm browsing Anthropic's agent-sdk-workshop repo. What does the Account Intelligence exercise actually have you build?**

You build a pre-renewal briefing agent. The Account Intelligence Agent is one of the breakout exercises in the `anthropics/agent-sdk-workshop` repository, and its user is an AE (account executive) who is about to get on a renewal call. Before that call, the agent reviews three things about the account: its usage, its interaction history and its risk signals. It then tells the AE what they are walking into. The exercise works with mock accounts that all have renewals coming up, and you experiment with the agent's components and system prompt to see how the briefing changes.